**Controlling MCP across an enterprise and switching thinking in the IDE**

An organization that wanted to decide centrally what its Claude Code users could and could not use through MCP gained support for that on October 17, 2025. Users working in an IDE could also turn thinking on or off with a new toggle from that date. These two additions made up Claude Code 2.0.22, and the organizational feature was the enterprise-managed MCP allowlist and denylist.